**Two environment keys here: one came with the Helm install of self-hosted Claude Managed Agents, one I made for workers we run ourselves. Same renewal procedure for both?**

No, the procedure depends on who created the key. For the key that the Helm charts created, run the `cma-server` chart's `helm upgrade` at least once in the key's last 60 days, which stores a new key, and then restart the dispatcher so that it reads it. The charts renew only their own key, so your hand-made key is never touched by that upgrade. Replace it with the admin CLI, `cma-server-admin`, which sits at the top of the release archive: mint a new key for the same environment, move your workers to it, and revoke the old one.